A volunteer at a community theatre has finished the season handbook in Google Docs. Some members will read it online, others will get a PDF, and the printer has asked for a Word file. She is unsure whether the handbook is easy to follow, whether everyone can use it, and whether the exported copies will hold up.

A skill in Automations.app's Google Docs Skills plugin, found in the Claude marketplace, addresses all three worries. Its name is `google-docs-accessibility-and-export`, and it checks a Google Docs document for readable structure, accessibility and usable PDF or DOCX export. The structure check matches her first question, the accessibility check her second, and the export check covers both the members' PDF and the printer's DOCX file. The skill comes as one of the plugin's 12 skills, added with "Add to Claude" on the listing.